Writing the handover notes for a woodworking-plans assistant, a departing developer reaches two blank rows in the platform table: "How long does conversation history last?" and "Retention category". He had assumed that history expired by itself and never wrote cleanup code.

For Claude Managed Agents, a beta feature that uses the header `managed-agents-2026-04-01`, sessions are stateful resources. Their transcripts persist until the developer deletes them, so old conversations about dovetail joints remain until the app removes them with the session delete operation. For the second row, Managed Agents is not eligible for ZDR (zero data retention). There is a single exception: self-hosted Managed Agents under Legacy ZDR. The notes should say that history stays until deleted, and that any cleanup is a task for the app's own code.